# Decision guide: keep, flag or clear a privilege designation

This guide follows the privilege-log-review skill in the litigation-legal plugin of Anthropic's claude-for-legal repository, which gives Claude rules for a first-pass review of a privilege log.

**Is the call uncertain?** Signs include an unclear dominant purpose, borderline contemplation of litigation, mixed legal and business content, or an ambiguous third-party presence. If any applies, the "three-state rule" governs: keep the privilege designation on and add a ⚠️ flag for the attorney. Claude is never to decide silently that a subjective threshold has not been met. The reasoning is to prefer the recoverable error. Over-marking can be fixed by the attorney in review (a two-way door), while under-marking waives privilege (a one-way door).

**Does the entry involve in-house counsel?** Check the jurisdiction first, because the skill treats this privilege as jurisdiction-specific and contested. No such communication may be labeled "confidently privileged" unless the applicable privilege regime is stated.

- *US forum.* Ask whether the communication was made to obtain or provide legal advice and whether the attorney acted in a legal rather than business capacity. If so, it is generally privileged, though the distinction is fact-specific and contested.
- *UK.* The privilege is generally recognized, subject to the "dominant purpose" test and scrutiny of legal versus commercial advice.

**Is the jurisdiction non-US, or are EU regulators involved?** Then the ✅ "confidently privileged, no flag" tier does not exist for in-house communications, because that tier skips attorney review. Route every one to 🟡 "flag for attorney review with jurisdiction note," for review by a litigation specialist in that jurisdiction before privilege is asserted.